Norwegian Bank Investment Management (NBIM), manager of Norway's sovereign wealth fund, partnered with Anthropic and AWS to deploy Claude across its entire organization. According to Anthropic's financial services guide to building autonomous AI agents, the implementation uses Claude for Enterprise together with custom API integrations. The work it supports ranges from investment analysis to administrative tasks, and NBIM set a goal of 20% efficiency gains across all operations.